**Q: My plan was to delete the Claude API user profile right away and clean up the code that still passes its ID afterwards. Is that fine?**

That sequence is backwards. With the Claude API's Delete User Profile endpoint, `DELETE /v1/user_profiles/{user_profile_id}` (in the beta section of the API reference), the instruction is to stop sending the profile's ID first. So change your application so that it no longer sends that `uprof_...` ID, and make the delete call after that. For what happens to a profile once it has been deleted, consult Anthropic's User profiles guide, which covers the aftermath of a delete.